Each new hire on Wen's platform engineering team copies install instructions from a wiki to get the company's Claude Code plugin. Wen, whose company is on an Enterprise plan, wants machines to get it without that manual step.

Claude Code managed settings handle this for an organization on a Team or Enterprise plan: Claude Code installs the plugin on every machine that receives the settings. Wen can deliver them in one of three forms: server-managed settings, an MDM policy, or a `managed-settings.json` file.

Two keys do the work. `extraKnownMarketplaces` registers the company's marketplace, which is a Git repository whose `.claude-plugin/marketplace.json` lists the plugin. `enabledPlugins` installs plugins from that marketplace. Each machine fetches the marketplace itself, so a private repository requires Git credentials already present on the machine.